A computing instructor is planning an exercise in which an agent writes a small script and then tests it. He needs to know whether a locked-down sandbox will let the agent run something it has just written.

In the NVIDIA OpenShell demo for Claude Managed Agents in anthropics/claude-quickstarts, it will. `/workspace` and `/tmp`, the only places where the sandbox can write files, are both writable and executable. The agent can write a program in either directory and run it.

That program runs under the same policy as everything else in the sandbox, the file and network rules in `policy.yaml`. So the exercise works if the script lives in `/workspace` or `/tmp`, and the script gets no access to paths or hosts that the policy denies. The policy does not prevent the agent from running code of its own making.